Printing Anthropic Go SDK spans in a terminal takes six steps with OpenTelemetry for Go, and the registration steps must run before the first call that should be traced.

1. Create a console exporter: `exporter, err := stdouttrace.New(stdouttrace.WithPrettyPrint())`.
2. Wrap it in a tracer provider: `provider := sdktrace.NewTracerProvider(sdktrace.WithSyncer(exporter))`.
3. Schedule cleanup: `defer provider.Shutdown(ctx)`.
4. Register the provider: `otel.SetTracerProvider(provider)`.
5. Register the propagator so the SDK sends a `traceparent` header: `otel.SetTextMapPropagator(propagation.TraceContext{})`.
6. Build the client: `client := anthropic.NewClient()`.

The package doing the printing is `stdouttrace`, and its `New` function also returns an `err` that the program should check.